No code in a veterinary clinic's scheduling assistant touches earlier messages, yet some chats begun on Claude Fable 5.2 lose their reasoning whenever a busy-hours fallback sends them to a different model.

With preserved thinking on the Claude API, a `thinking` block's `signature` records the model that produced it as well as the conversation before it. A model check, separate from the check for edited history, decides whether the current model can read the block at all. A conversation routed to a model that cannot read its thinking yields `model_binding_mismatch`.

In a preserved-thinking migration report, these losses stay out of the "Causes found" table. They go under "Reasoning lost by routing", which lists the conversations sent to a model that cannot read their thinking, the turns affected, and the routing decision recommended for the fallback.